**`BetaManagedAgentsExecutionIdentity`**

`BetaManagedAgentsExecutionIdentity` is the type that the beta Claude Managed Agents API returns in its responses to describe the execution principal for runs of an agent. It is a union with two members. A given value is either a `BetaManagedAgentsAWSRoleExecutionIdentity` or a `BetaManagedAgentsServiceAccountExecutionIdentity`, covering an AWS role and a service account respectively.

```
BetaManagedAgentsExecutionIdentity =
  BetaManagedAgentsAWSRoleExecutionIdentity
  or BetaManagedAgentsServiceAccountExecutionIdentity
```